**Stopping repeated environment setup between sessions**

Each time Claude resumes work on a developer's podcast hosting dashboard, it starts without the earlier conversation. The developer watches the opening minutes go to working out again how to launch the development server, which command runs the tests, and how to call the linter, the tool that checks code style and errors.

Anthropic's guidance for current Claude models addresses this with convenience tools. In tasks that span multiple context windows, encourage Claude to create a setup script such as `init.sh` that gracefully starts servers and runs test suites and linters. Having the script prevents repeated work when Claude continues from a fresh context window.

A prompt for the dashboard's first session might read:

```text
Create init.sh to gracefully start the server, run the test suite, and run the linter.
```